# Code review: a ConfigChange hook meant to lock Claude Code project settings

The pull request adds a Claude Code `ConfigChange` hook, which runs when a configuration file changes mid-session. Its script always prints this JSON:

```json
{
  "decision": "block",
  "reason": "Configuration changes to project settings require admin approval"
}
```

The description says that the hook "rejects every settings edit and tells the developer why."

**1. It blocks a reload and doesn't reject the edit.** A top-level `"decision": "block"`, like exit code 2, skips the settings or skill reload that follows the change. Omitting `decision` allows the reload. Discarding a settings change takes two manual steps: undo it on disk, then restart each running session.

**2. Nobody will read the explanation.** The `reason` field is accepted but never shown. Switching to exit code 2 with text on stderr doesn't help, because a blocked change surfaces no message to the user or to Claude either way. Adding `systemMessage` or `continue` fails too, since Claude Code discards both for this event. Claude Code only writes a line to the debug log.

**3. Managed policy passes through.** The hook still fires for `policy_settings` when a managed settings file on the machine changes, but any blocking decision is ignored, so that enterprise-managed settings always take effect. Logging those edits works.

**4. Some saves skip the hook.** When a developer picks **Yes, and don't ask again**, or saves through `/permissions` or `/model`, the change applies in that session with no `ConfigChange` run. Another open session that loads the same file does run its hooks.

Requested change: rewrite the description to say that the hook silently skips reloads, and list items 3 and 4 as exceptions.